**Q: Inside my Claude Code worktree I switched to my own `release-fix` branch and made a few commits there. Now it asks me to keep or remove the worktree on exit. Will removing wipe `release-fix`?**

It won't. When you exit an interactive Claude Code session in a worktree Claude created with git, and the worktree is on a branch other than its own that has commits past the worktree's starting commit, Claude prompts you to keep or remove the worktree. Either answer keeps that other branch and its commits, so `release-fix` survives.

What removal deletes is the worktree directory and the worktree's own branch, the one Claude created with it (by default named `worktree-<name>`). Copy out any gitignored files such as `.env` from the directory first, because they go with it.